The voice assistant for a hotel front desk sends Claude's replies to a text-to-speech engine, which cannot pronounce ellipses. Its developer first tried a forceful three-word rule in the prompt:

```text
NEVER use ellipses
```

For current Claude models, meaning Claude 4.6 and later models and Claude Haiku 4.5, that bare rule is the less effective version. The more effective prompt states the same restriction together with its reason:

```text
Your response will be read aloud by a text-to-speech engine, so never use ellipses since the text-to-speech engine will not know how to pronounce them.
```

The longer sentence tells Claude where its output is going and what breaks there. Supplying the motivation behind an instruction gives Claude more information about the developer's goal, and Claude can generalize from that explanation when it writes replies meant to be spoken.